**Chat app here. Someone asks "any update?" while a long job runs and Claude is waiting on it. How should I order the next message?**

With async tools on the Claude API, a user message ends your hold on the wait call. Build one message containing the wait call's answer and any late results, with the user's text last.

If a call is still running, Anthropic recommends ending the answer's `content` with a space followed by this text:

```text
If a message from the user follows that you have not answered and it needs a tool call, make that call now. Otherwise write your reply in a response with no call, even if you can only say that the work is still running. Do not call wait in that response.
```